The owner of a small bakery chain spends part of every month clicking through payroll screens and wonders whether she could simply describe what she wants in ordinary sentences and have an assistant handle it. Zoho Payroll is listed on Claude's marketplace, at claude.com/marketplace/plugins/zohopayroll, as a connector, meaning a link that lets an AI assistant work with an outside service. The listing says that the Zoho Payroll MCP Server lets AI assistants manage payroll operations, payroll processing and employee compensation using natural language. That matches her goal, because the instructions are given in plain words. To set it up, she opens the Zoho Payroll listing on the marketplace and uses its "Add to Claude" link, which opens in a new tab.